**Q: I'm building the Ruby weather server from the MCP tutorial. What does `get_alerts` take as input? Can I pass "California"?**

No, the full name won't get through. In the Model Context Protocol (MCP) weather server written with the Ruby MCP SDK, `get_alerts` has one required input, a string called `state` that must be exactly two characters long. It's meant for a US state code such as CA or NY:

```ruby
input_schema(
  properties: {
    state: {
      type: "string",
      minLength: 2,
      maxLength: 2,
      description: "Two-letter US state code (e.g. CA, NY)"
    }
  },
  required: ["state"]
)
```

The `minLength: 2` and `maxLength: 2` constraints are part of the schema that clients see, and the SDK rejects a call that breaks them before the tool's code runs. "California" is ten characters, so send "CA".